**Markdown table display limit in Claude Code**

Claude Code limits how much of a long Markdown table it draws in the terminal. Once a table has more than 200 rows, the terminal shows the first 200 and then a line reading `… N more rows not shown`. The limit applies to the display only. The conversation still holds the complete table, and the `/copy` command copies all of its rows. If a table is too big to read comfortably in the terminal, ask Claude to write it to a file.